A log showing one tool call, a round trip, then another call that never needed the first result points to a specific situation with Claude Fable 5.1 on the Claude API. It arises when the task only implies what comes next and the request does not list the items. The settings where this might happen are computer use, custom coding agents and bash-and-editor harnesses. Had the request named each thing to fetch, Claude Fable 5.1 would usually have made parallel tool calls, all in a single response.